Twinkle Hub, which makes official open data queryable and is listed in the Claude marketplace, includes the United Kingdom among its seven jurisdictions. Its UK coverage has four parts: parliamentary bills, members, food hygiene ratings and the national data catalogue. These are reached through the same interface as its data for the other jurisdictions.